Sending a file to Confluence under a filename that is already attached produces a new version of that attachment. Whether the file is new or a repeat, the request must include the header `X-Atlassian-Token: nocheck`, and it is sent as `Content-Type: multipart/form-data` with the upload in the `file` field; `comment` and `minorEdit` may be added. Per the confluence-api skill's reference in Anthropic's claude-tag-plugins repository, this upload goes to the v1 API, under `/rest/api/`:

```
POST /rest/api/content/{id}/child/attachment
```